**Token counting URL for Microsoft Foundry**

Microsoft Foundry exposes the Claude Token Count API, which counts the input tokens of a Message without creating it, under the `services.ai.azure.com` domain. The Foundry resource name is the subdomain, written here as the variable `$ANTHROPIC_FOUNDRY_RESOURCE`, and the path begins with `/anthropic` before `/v1/messages/count_tokens`. A client sends a POST request to:

```
https://$ANTHROPIC_FOUNDRY_RESOURCE.services.ai.azure.com/anthropic/v1/messages/count_tokens
```